Valence, maker of the AI coach Nadia, received an urgent customization request from a client and turned to Claude Tag, which lets a team tag @Claude in Slack. Claude checked the code and, working with an engineer, confirmed that the customization could ship with no code change. A teammate had a solution ready for the client in under an hour, as reported in the Claude Tag guide for startups dated November 13, 2026.